About an hour on one GPU is what a first run of de novo miniprotein binder design takes, according to the Binder Gauntlet guide from Anthropic. The results are read in `report.md`, `designs.csv` and `dossier.md`. Reaching that point involves completing `TOOLS.md`, opening Claude Code in the working folder, pasting the guide's setup check, correcting whatever the check reports, and only then pasting the design brief that starts the `binder-gauntlet` skill's design run.